**Understanding a PayPal API error with Claude**

A developer who receives an error code or error message from a PayPal API needs to know what it means and what to do next. The PayPal plugin for Claude, found in the Claude plugin marketplace, has a slash command that covers both needs by giving an explanation of the error together with actionable solutions. That command is `/explain-error`.